# The "Earlier in this session" row in Claude Code's `/tasks`

"Earlier in this session" is a row in Claude Code's `/tasks` view that version 2.1.319 added on November 6, 2026. It lists subagents that have finished. From there you can reopen one and send it a message, and this works even after the subagent has left the list or after you restart.